**Who created a key versus who it acts as, when listing API keys**

Two different questions can be asked about the people behind an API key in the Claude API: who made it, and which user or service account it acts as. The List API Keys endpoint (`GET /v1/organizations/api_keys`) has a separate optional filter for each. The acting identity is selected with `principal_ids[]`. To get the keys that one User created, pass that User's ID as a string in `created_by_user_id`.